Dana, a baker, has a notebook with twelve sourdough trials in it. Some loaves rose and some collapsed, and she is about to buy a sack of a new flour without knowing which group it will join. She wants help reasoning about the thirteenth loaf before she spends the money.

A plugin in the Claude plugin marketplace on claude.com is aimed at this kind of question. It is called "What If the Theorist Built This", and its maker is Lex from SigmaStudioz. The listing states its purpose in one sentence: "Find the rule behind a family of results, predict the next case before building, and pick where the rule says success is possible."

Dana's twelve trials are the family of results, and the new flour is the next case. To get the plugin, she opens its marketplace page and selects "Add to Claude".